**Running concurrent self-hosted sessions that attach one memory store**

Concurrent self-hosted Claude Managed Agents sessions collide on a single host if they attach the same memory store. A store's location under `/mnt/memory/` is derived from its name, so both sessions would require an identical path, and simultaneous mounting is not possible. The fix is to isolate them by giving each session a separate sandbox. Launching one container for each claimed session does this with no extra handling, and the approach is called sandbox-per-session.